**`AllowAnthropicCMEKDecryptExistingData`: full text and condition**

`AllowAnthropicCMEKDecryptExistingData` grants Anthropic's role `kms:Decrypt`. Add it when replacing the policy on an AWS KMS key that already protects data as a customer-managed encryption key (CMEK), so that Anthropic can still decrypt that data.

```json
{
  "Sid": "AllowAnthropicCMEKDecryptExistingData",
  "Effect": "Allow",
  "Principal": {
    "AWS": "arn:aws:iam::915198916910:role/anthropic-cmek-client-us"
  },
  "Action": "kms:Decrypt",
  "Resource": "*",
  "Condition": {
    "StringEquals": {
      "kms:EncryptionContext:anthropic:compartment_uuid": ["<COMPARTMENT_UUID>"]
    }
  }
}
```

Fill the array with the compartment ID of every workspace the key is attached to now or was attached to before.